`azure_base_url` is a manifest parameter for the Claude Office add-ins (Claude for Excel, PowerPoint, Word and Outlook). It applies to the Foundry direct connection, in which the add-in calls a Microsoft Foundry resource, and it routes that traffic through a gateway or proxy that the organization operates, such as Azure API Management. The value is the gateway's base URL with its path included, and it must use HTTPS:

```
https://ai-gateway.example.com/foundry/anthropic
```

An admin enters the same value here that they would set as `ANTHROPIC_FOUNDRY_BASE_URL` for Claude Code.